In a text adventure game, the narrator sometimes needs an instruction for a single turn, such as describing the room as pitch dark while a torch is out. The developer's workaround has been to add the note and later edit it out of the history by hand.

Claude Platform offers turn-scoped system messages for this, which use `clear_at`. The feature is in beta on the Claude API, Claude Platform on AWS, Amazon Bedrock, Vertex AI and Microsoft Foundry. Requests enable it with `mid-conversation-system-clear-at-2026-08-21`, and on Bedrock and Vertex that string is passed as a beta value.

The model list is the same as for mid-conversation system messages: Claude Opus 5, Opus 5.6, Opus 5.5, Opus 4.8, Fable 5, Fable 5.1, Fable 5.2, Mythos 5, Mythos 5.1, Mythos 5.2, Sonnet 5.6, Sonnet 5.5 and Haiku 5.5. A game built on Claude Sonnet 5 cannot use it.